The mobile team at a small travel company agreed on review rules months ago, yet reviewers keep forgetting half of them. Lucía, their engineering manager, wants each pull request measured against the same list.

"Custom PR Review Checklist" in the Claude Code Action solutions guide (`docs/solutions.md` in `anthropics/claude-code-action`) is meant for enforcing a team's specific review criteria. The workflow triggers on the `pull_request` types `opened` and `synchronize` (new commits), and it puts a structured Markdown checklist inside the `prompt` given to Claude. The example begins with "Review this PR against our team checklist:", lists the items, and ends with these instructions:

```yaml
For each item, check if it's satisfied and comment on any that need attention.
Post a summary comment with checklist results.
```

The expected output is a systematic review with checklist results and specific feedback. Lucía would write her team's own rules as the items.